**No extra coordinate state after a magnified view**

Your desktop driver doesn't need to remember that the last image it sent covered only part of the screen. Points from supported models such as `claude-opus-5-6` stay tied to the full screenshot throughout. If full screenshots are 1280x720 and the display is 2560x1440, then `[640, 360]` means display pixel `(1280, 720)` both before and after the partial view. The tool that returns such a view is `zoom`, implemented on a subclass of `BetaAbstractComputerToolset20260801`, which is in beta in Anthropic's Python and TypeScript SDKs.